An engineer at a freight brokerage has budgeted time to build his MCP server twice: once for customers who type its address into Claude, and once for Anthropic's public catalog. He assumes that each route needs its own plumbing.

They share it. Directory connectors (servers listed in Anthropic's directory after review) and custom connectors (servers added to Claude by URL) run on the same MCP infrastructure, with the same transport and authentication. What separates them is review, discoverability, distribution and some features, such as file transfers.

One runtime caveat does belong in his plan. His server includes an MCP App, and a developer should plan for an MCP App's views to lose some device features when the server is used as a custom connector. He can drop the duplicate build and instead check how those views hold up for customers who add the server by URL.